Writing and trying out code locally against Claude Models on Google Cloud (Google managed) calls for one piece of Google software on top of a project that can use Agent Platform, a suitable IAM role and Google Cloud credentials. A developer who is preparing a workstation for this Google-operated Claude offering should put that install on the setup checklist. The tool required for local development is the gcloud CLI.